**Review comments on a JavaScript logger for rate-limited Claude API calls**

A pull request adds this function, which summarizes a Claude API 429 response from its HTTP headers:

```javascript
function summarize(headers) {
  return {
    waitSeconds: Number(headers.get("retry-after")),
    resetSeconds: Number(headers.get("anthropic-ratelimit-requests-reset")),
    requestsLeft: Number(headers.get("anthropic-ratelimit-requests-limit")),
  };
}
```

**Comment 1: `waitSeconds`.** Some 429 responses arrive without `retry-after`, and the one for reaching the monthly spend cap never has it. `Number(null)` is 0, so the summary would suggest retrying at once. Keep the missing case distinct. When the header is present, callers should wait out its seconds, since retrying sooner might fail.

**Comment 2: `resetSeconds`.** Only `retry-after` is a number of seconds. Reset headers hold an RFC 3339 timestamp marking when the limit is fully replenished, so parse this one as a date.

**Comment 3: `requestsLeft`.** A `-limit` header is a ceiling. This one is the maximum number of requests allowed within any rate limit period, and `anthropic-ratelimit-tokens-limit`, `anthropic-ratelimit-input-tokens-limit` and `anthropic-ratelimit-output-tokens-limit` give the matching maximums for tokens. What is left is in `anthropic-ratelimit-requests-remaining`.

**Comment 4: attribution.** Record `anthropic-workspace-id`. It carries the ID of the workspace that the API key or access token resolved to, which is the workspace the call counted against.

```javascript
function summarize(headers) {
  const retryAfter = headers.get("retry-after");
  const reset = headers.get("anthropic-ratelimit-requests-reset");
  return {
    waitSeconds: retryAfter === null ? null : Number(retryAfter),
    fullyReplenishedAt: reset === null ? null : new Date(reset),
    requestCeiling: headers.get("anthropic-ratelimit-requests-limit"),
    requestsLeft: headers.get("anthropic-ratelimit-requests-remaining"),
    workspace: headers.get("anthropic-workspace-id"),
  };
}
```